**Q: My Managed Agents loop executes a custom tool the moment it sees `agent.custom_tool_use`. If the agent emitted it, it's approved, right?**

Not necessarily. In Claude Managed Agents, an `agent.custom_tool_use` event carries an `evaluated_permission` field, and your orchestrator (the process reading the event stream) should execute the call directly only when the value is `'allow'`. The values `'ask'` and `'deny'` need different handling and should not fall into the branch that runs the call.

Add the check to your condition. For a custom tool named `linear_graphql` in TypeScript:

```ts
if (event.type === 'agent.custom_tool_use' && event.name === 'linear_graphql' && event.evaluated_permission === 'allow') {
  // execute with host-side credentials, then send user.custom_tool_result
}
```